A help desk technician at an accounting firm is about to move a partner from an aging Windows 10 PC to a new one by copying the partner's Claude folders across. The firm installed Claude Desktop on third-party (3P) with the MSIX installer, so two checks come first. On Windows with that installer, an administrator contacts their Anthropic representative before copying the data if at least one of these holds:

* The Windows build of one or both devices is below 22000, as on Windows 10.
* On the old device, the folder `C:\Users\<user>\AppData\Local\Packages\Claude_pzs8sxrjxfjjc\LocalCache` contains a `Local\Claude-3p` or `Roaming\Claude-3p` folder.

The old PC already meets the first condition, so the technician holds off on the copy and gets in touch with the representative.